Catch reports at a fishing-tackle shop's website are tidied by a PHP script on Claude Opus 4.1, and a sibling script uses Claude Opus 4.5. Both write the opening of Claude's answer themselves so that it starts as JSON, and both pass `output_format`.

For Claude Opus 5.6, that hand-written opening, a prefilled assistant turn, has to go, because the model rejects prefill. Requests from either older model also lose:

- sampling parameters
- the `disabled` thinking type
- thinking budgets, replaced by an effort level
- forced tool use, replaced by `auto`

Any computer use moves to the toolset, with the agent loop updated to match.

The format setting changes too: `output_format` is replaced by `output_config.format`. The shop's PHP code writes it as `outputConfig.format`, which is also the Java name. Ruby uses `output_config.format_`, while C# and Go use `OutputConfig.Format`.